Lucía administers Claude for an analytics group and has been asked to stop a routine report refresh from being halted in one Slack channel. She knows it can be pre-approved but not where to click.

The Claude Tag feature is an auto mode allow rule, a sentence that lets one action run without Claude's permission checker stopping it. To add one:

1. Go to **Claude's access > Channels** at `claude.ai/admin-settings/claude-tag?access=channels`.
2. Open the page for the scope: **Slack** for the whole organization, a workspace, or a channel.
3. On the **Advanced** tab, find **Auto mode allow rules** under **Sessions**.
4. Select **Add rule** and write one plain sentence.

Editing the list needs the same admin access as the scope's other **Advanced** settings. Lucía should choose the channel's page and word the rule narrowly, since the action then runs without in-the-moment approval.